Lena is sketching an internal service for a university media library. Staff will submit large groups of recordings for transcription, check on them later and remove submissions they no longer want. She needs a tidy set of addresses for her server to expose.

Zoom Scribe's batch mode suits a small family of routes. The Scribe "Samples Validation" reference in the Zoom plugin for Claude (anthropics/knowledge-work-plugins) takes this detail from Zoom's scribe-quickstart sample and says batch helper routes are naturally expressed as:

```
POST /batch/jobs
GET /batch/jobs
GET /batch/jobs/:jobId
GET /batch/jobs/:jobId/files
DELETE /batch/jobs/:jobId
```

Two routes work on the collection of jobs, and three address one job through `:jobId`. These are helper routes for Lena's own proxy server. For Zoom's endpoints and request shapes, the reference says to rely on the AI Services docs and the API Hub inventory.